**Q: Is there one API call that shows me every plugin marketplace in our Claude Enterprise org, including the ones individual employees set up for themselves?**

Yes. The List Plugin Marketplaces endpoint, part of the beta Plugins API in the Claude API, returns the marketplaces that Plugins live in. A single listing covers both kinds: the marketplaces the organization owns and the personal marketplaces that belong to its members. Results are ordered newest first, so the most recently created marketplace leads the `data` array.

```bash
curl https://api.anthropic.com/v1/organizations/plugin_marketplaces \
    -H 'anthropic-version: 2026-10-21' \
    -H "Authorization: Bearer $ANTHROPIC_API_KEY"
```

The Plugins API is for Claude Enterprise organizations only. Claude Platform (Claude Console) organizations and organizations with HIPAA readiness enabled can't use it.